Before writing any code, the developer of a car rental company's help chat has to settle which model to call. Finance worries about the bill, the support team worries about wrong answers on fuel and mileage rules, and the product manager wants replies before renters give up.

Those three concerns are the ones that decide model choice for a customer service agent on the Claude API: cost, accuracy and response time. Picking a model means trading them against one another. Claude Opus 5.6 is the recommended starting point because it balances all three, so the developer can build the first version on it.

If testing shows that speed needs more weight, the first adjustment is a lower effort level. Claude Haiku 5.5 is the model to try when retrieval-augmented generation (RAG), tool use or long prompts still leave replies too slow.